**A layout for recording an idea as a proto-spec**

A short Markdown file can say who raised an idea, what state the draft is in, what is wrong today, what result is wanted, who and what it touches, which limits apply, and what remains undecided. Anthropic's AI-native SDLC playbook illustrates this with a claims status request from J. Ortiz in claims operations. Stripped of its body text, the structure reads:

```markdown
# Intent: claims status self-service
Author: J. Ortiz (claims operations). Status: draft.
## Problem
## Proposed outcome
## Affected users and systems
## Constraints
## Open questions
```

This outline comes from the playbook's sample `intent.md`.